**I'm new to running Claude on Google Cloud. Can I assume every Claude model is available wherever I deploy, or is there somewhere to look that up?**

Look it up first, because the lineup on Claude Models on Google Cloud (Google managed) varies from one region to another. A model ID that exists on this offering is not necessarily served in the region you have in mind.

There are two places to check. One is Model Garden (https://cloud.google.com/model-garden), where you search for "Claude". The other is Google Cloud's page titled "Anthropic Claude models on Agent Platform". Agent Platform is the Google Cloud service that this offering is part of.

One limit is worth knowing in advance: regional endpoints, which send requests to a single named region such as `us-east5`, serve only Claude Sonnet 4.6 and earlier models.